**`idle` as the last condition before archiving or deleting a session**

`idle` is the status to wait for before you archive or delete a Claude Managed Agents (beta) session, but closing its workflow runs comes first. A workflow run is an execution of a program that an agent writes to run many agents. Ask the agent to stop the runs, or wait until each has ended, and send the request once the session is `idle`. Waiting on a paused run can be slow, because it ends by itself only when its lifetime passes.